Yusuf's weather lookup for a roofing company needs a short code like `NY`, not a full name like "New York". He was about to write a lookup table of state names, but he would prefer that the tool state up front what it accepts.

For a Model Context Protocol (MCP) tool, that belongs in the input schema. In the TypeScript MCP SDK (2.0.0 or higher), `inputSchema` is a zod object that can both constrain and describe each argument. The `get_alerts` tool in the official weather server example declares it this way, with `z` imported from `zod/v4`:

```typescript
inputSchema: z.object({
  state: z
    .string()
    .length(2)
    .describe("Two-letter US state code (e.g. CA, NY)"),
}),
```

`.length(2)` is the constraint, and `.describe()` explains the expected value with examples. Yusuf places this entry in the config object that he passes to `server.registerTool()`, and his handler receives the argument as `({ state })`.